Scanning only the unindented keys of the Field monitor frontmatter in Claude Managed Agents will not turn up the effort setting. Those keys are `name`, `description`, `model`, `mcp_servers`, `tools` and `metadata`. The effort level is one step deeper in `agent.md`, directly after the line that selects `claude-opus-5-6`. There, nested under `model`, it is written as `effort: low`.

```yaml
model:
  id: claude-opus-5-6
  effort: low
```